Jonas saves out of habit every few seconds. Using Claude Code in VS Code, he sees a side-by-side view of a suggested edit open, saves it at once, and gets a notification instead of an applied change.

This behavior dates from Claude Code 2.1.331 (November 23, 2026). That release changed saving a proposed diff so that it accepts the edit only after the user clicks or types in the proposed side, which is the right side. A notification appears when a save is refused, and also when closing with Save applies nothing. Jonas needs to click in the right side and then save.

The release also changed diffs that come from a terminal session. They open without moving keyboard focus, and beside a file with unsaved changes. To answer one, he clicks Accept or uses the terminal.